What If the Tactician Built This, a negotiation plugin by Lex from SigmaStudioz in the Claude marketplace, is described in its listing as playing "each real option forward to its end state, including how the other side will answer." By that account, the plugin follows every genuine choice through to where it finishes, and the counterparty's reply is counted as part of each projected outcome.